A mobile developer working in Claude Code's auto mode sees a command get refused. She wants to find it again and give it another try, and she'd like to handle similar refusals with a script.

Both needs were met in Claude Code 2.1.89. Commands denied in auto mode now show a notification, and they appear under `/permissions` in the Recent tab, where pressing `r` retries one.

For the scripted route, the release added the `PermissionDenied` hook, which fires after auto mode's classifier denies an action. The hook can tell the model that it can retry by returning:

```
{retry: true}
```

So she opens `/permissions` → Recent and presses `r` for today's command, then writes a `PermissionDenied` hook for the cases where a retry should be offered automatically.